"Notes on confidentiality" is the last part of the `matter.md` template in the matter-workspace skill of Anthropic's corporate-legal plugin (claude-for-legal repository). Matters carry one of three confidentiality levels: standard, heightened or clean-team. The notes explain a heightened or clean-team level, as the template's placeholder shows:

```markdown
## Notes on confidentiality

[If heightened or clean-team, describe why. Who may see matter files. Whether cross-matter context is permissible even if globally on.]
```

Cross-matter context is the plugin's practice-level flag that governs reading across matter folders.